# Recipe: a saved screenshot and a hosted image in one Claude API call from C#

The goal is a single question about two pictures, one stored as `chart.png` on disk and one reachable at a URL. The Anthropic C# SDK lets one user message carry both, each with its own source type.

**Prepare the local file.** `File.ReadAllBytes` loads the bytes and `Convert.ToBase64String` turns them into the string that becomes `Data` on a `Base64ImageSource`. The `MediaType` is set alongside it. The hosted picture needs only a `UrlImageSource` with its `Url`.

**Build and send.** Both `ImageBlockParam` entries come first here, followed by the question.

```csharp
using System;
using System.Collections.Generic;
using System.IO;
using System.Linq;
using Anthropic;
using Anthropic.Models.Messages;

AnthropicClient client = new();
string png = Convert.ToBase64String(File.ReadAllBytes("chart.png"));

var response = await client.Messages.Create(new MessageCreateParams
{
    Model = "claude-opus-5-6",
    MaxTokens = 1024,
    Messages =
    [
        new UserMessageParam
        {
            Content = new List<ContentBlockParam>
            {
                new ImageBlockParam { Source = new Base64ImageSource { Data = png, MediaType = MediaType.ImagePng } },
                new ImageBlockParam { Source = new UrlImageSource { Url = "https://example.com/chart.jpg" } },
                new TextBlockParam { Text = "What is in these images?" },
            },
        },
    ],
});

foreach (var text in response.Content.Select(b => b.Value).OfType<TextBlock>())
{
    Console.WriteLine(text.Text);
}
```

**Resist one simplification.** `Messages` is written with square brackets and compiles. Shortening the message's `Content` the same way produces error CS9174, so `new List<ContentBlockParam> { ... }` stays.

**Read the reply.** The LINQ chain takes each block's `.Value` and keeps only the `TextBlock` instances. The string to print is in `.Text`.